**How to Start, Bound and Cancel a Ralph Loop Session**

The Ralph Loop plugin for Claude repeats one prompt until a task is finished. These steps cover a session from the first command to the last.

**1. Write the prompt.** The plugin's marketplace listing recommends prompts that state explicit completion criteria and success metrics, and says these give the best results. Spell out what finished work looks like and how success will be measured before you start the loop.

**2. Choose the two stopping conditions.** The completion promise is the text Claude outputs to end the loop, and you set it with `--completion-promise`. The iteration limit is the maximum number of passes, and you set it with `--max-iterations`.

**3. Run the command.** Type `/ralph-loop`, then the prompt in quotation marks, then the options:

```
/ralph-loop "your prompt here" --max-iterations 10 --completion-promise "DONE"
```

Replace the placeholder text with your own prompt. In this command the limit is 10 iterations and the promise is the word `DONE`.

**4. Let the loop run.** It keeps going until Claude outputs the completion promise or the iteration limit is reached. With the command above, the loop ends when Claude outputs `DONE`, or on reaching 10 iterations if that comes first.

**5. Stop early if you need to.** You do not have to wait for either condition. A running session can be cancelled at any time:

```
/cancel-ralph
```